The mcp-builder skill, Anthropic's guide for creating MCP (Model Context Protocol) servers that let LLMs interact with external services, calls for actionable error messages. In its words, "Error messages should guide agents toward solutions with specific suggestions and next steps." The skill lists this among the principles of modern MCP design to understand during its first phase, Deep Research and Planning.